A `*` domain entry in Claude Tag allows every host for requests that go through Agent Proxy, the proxy that carries a channel sandbox's HTTP and HTTPS requests. An admin creates it by entering `*` alone as the **Domain** in the **Add a domain** dialog, and the entry needs ports assigned. It admits requests to any host on those ports that use a method the entry allows, with no credential attached. The new entry stays **Read-only** until **All methods** or **Custom** is selected under **Advanced**.